Tickets are arriving at a nursing home operator's service desk, all saying that Claude Desktop wants an update and tells staff to ask their administrator. Samir, the administrator, turned off automatic updates months ago so that he could control release timing.

The behavior follows from that choice. In a Claude Enterprise organization with the HIPAA configuration, members on a Claude Desktop version older than the minimum see an **Update required** dialog. When automatic updates are turned off with the `disableAutoUpdates` key, the dialog tells the member to ask their administrator, so Samir must deploy each new version with his device management tool.

Once the newer version is on the device, the dialog has an **Update now** button instead. That holds on macOS, and on Windows where Claude Desktop was installed from the `.msix` package. The required version is v2.19675.0 or later, and Anthropic raises the minimum over time.